**Our district just got approved for Claude for Teachers. Is there a separate education console I need to find, or where do I actually manage this thing?**

Everything you need is in **Organization settings**. When a US K-12 school or district sets up Claude for Teachers, it receives a free Claude Enterprise organization, and that organization carries the standard Enterprise admin controls, all kept in that one place. From there you manage members and roles, require district single sign-on (SSO), provision members through SCIM, verify domains, block personal accounts on those domains, pick connectors, set a default model and organization-wide instructions, and track usage. The Claude Help Center's Admin management collection and its article "What is the Enterprise plan?" cover these controls in more depth.